Market scan is a research tool at World Wide Technology (WWT) that business teams shaped with Claude. According to Anthropic's case study, WWT's sales engineers arrived at customer meetings already briefed by it. The case study also describes a pre-sales application, built mostly by business users with Claude, and expects more sellers to gain a new way to engage their customers as that application reaches more of the company.